A canvas subscription in the Zoom Video SDK for Windows takes an aspect ratio and a resolution along with the window handle. For resolution, the rendering example in the Zoom plugin (`anthropics/knowledge-work-plugins`) recommends letting the SDK choose, which is `ZoomVideoSDKResolution_Auto`. For aspect ratio it recommends the balanced smart crop, `ZoomVideoSDKVideoAspect_PanAndScan`. Its subscription to a remote user's canvas uses this pair.

```cpp
IZoomVideoSDKCanvas* canvas = user->GetVideoCanvas();
if (canvas) {
    ZoomVideoSDKErrors err = canvas->subscribeWithView(
        hwnd,
        ZoomVideoSDKVideoAspect_PanAndScan,
        ZoomVideoSDKResolution_Auto
    );
}
```